**A knitting app can't scrub a wrong stitch count**

A knitting-pattern assistant saved an incorrect stitch count, and a repair script tries to redact that memory version through the Claude API. Running in a `limited` cloud sandbox on Claude Managed Agents (beta), it gets 403, even with a key from the session's organization.

The key is not at fault. From such a sandbox, API calls that create, update or delete memory stores or memories, archive a memory store or redact a memory version already return 403 with any organization's key. The repair has to run outside the sandbox.

Reads follow a different rule. Requests that read memory stores, memories or memory versions return 403 when another organization owns the key, in stages from December 14, 2026. These errors apply only to API calls and leave mounted memory files alone.